An online bookstore has a support bot that answers order questions at all hours. The team keeps a spreadsheet noting whose credential the bot currently borrows, and they swap it whenever staff change. They want the bot to have an identity of its own, with a clear way to shut it off.

Claude Platform's service account API key fits. This type of Developer API key acts as a service account rather than as a person. It works in one workspace or in the workspaces where the service account's role allows API use. Staff departures don't end it, and it stops working when the service account is archived.

To get one, an organization admin creates a key in the Claude Console and chooses the service account in the **Linked account** setting. When the bookstore retires the bot, archiving that service account ends the key too.